**Off-domain redirect URIs: the two exceptions in Linked billing**

Off-domain redirect URIs, meaning non-local ones that aren't on the homepage's domain, are allowed on a Linked billing app (Claude Platform OAuth, beta) in two domain-proof cases. The first is at publishing: domains that the organization proved earlier cover the homepage and every non-local redirect URI, which also skips **Prove your domain**. The second follows a homepage or redirect URI change to a live app, provided the organization proves each domain. Organizations with invoiced billing prove no domain, and the redirect URI rule doesn't apply to them.